**The `./sessions` to `/data` volume mount**

In the docker-compose setup of the "Hosting your agent" cookbook, the host directory `./sessions` is mounted at `/data` in the container of the Python Claude Agent SDK research agent. Transcripts and the server's session ID map live under `/data`, so they outlast `docker compose restart`. A follow-up sent to the same session afterward still has the earlier turns:

```bash
cd hosting/docker && docker compose restart && sleep 3
curl -N -s -X POST http://localhost:8000/sessions/demo-1/messages \
-H 'Content-Type: application/json' \
-d '{"prompt":"Summarize what we have discussed so far."}'
```